**Using your own Python tools alongside an external MCP server**

An agent may need tools written as functions in your application and also tools from an MCP server that runs as its own subprocess. The Claude Agent SDK for Python does not force a choice between them. Give each server a name, supply the object returned by `create_sdk_mcp_server` for the in-process one (called `sdk_server` here), supply a `"type": "stdio"` dict for the other, and pass both in the single `mcp_servers` dict of `ClaudeAgentOptions`.

```python
options = ClaudeAgentOptions(mcp_servers={
    "internal": sdk_server,
    "external": {"type": "stdio", "command": "external-server"},
})
```